**Text you erased may still be on your disk**

After a secret, personal data, or injected instructions are wiped from the visible messages, a copy may remain in Claude's reasoning, where you have no way to look or make changes. For Claude API models with preserved thinking, real deletion is needed: from the point where the text first showed up, every later `thinking` and `redacted_thinking` block comes out, and that is the full set if it appeared in `system` or `tools`. `"drop_block"` would leave them in what you store. Claude carries on minus that reasoning.